**Questions and answers on Anthropic's T-Mobile article**

*What is the article, and when did it appear?*
"How T-Mobile uses Claude to reimagine the customer experience" was published by Anthropic on claude.com on December 17, 2026. Its category is Enterprise and its featured product is Claude Code. The subject is T-Mobile's expanded use of Claude across its software engineering teams and the software development lifecycle.

*Who speaks for T-Mobile in it?*
Jeff Simon, who is Executive Vice President and Chief Information Officer at T-Mobile.

*What does he say about new offerings?*
In his words, "One of the most exciting ways that we're using Claude is to deliver new value propositions to our customers faster and easier than ever before."

*What does he say about troubleshooting?*
Simon said that before T-Mobile began working with Claude, following an issue through a transaction flow commonly took hours, if not days, because people had to go through logs, systems and transactions by hand. Using Claude and AI, he said, the company can do it in minutes.

*What changed for T-Mobile's app?*
T-Life is the app in which customers manage their wireless service and access benefits. The article reports that after the rollout of NexCode, T-Mobile's in-house AI development platform, new T-Life features were delivered at double the speed, and the app software release cadence doubled too. It also reports that the first level of review caught 70% of critical issues, before they reached customers.